**Q: So in binder-gauntlet's specificity section I want low scores on every panel protein, and low co-folding confidence proves my design is selective. Correct?**

Both parts are off. Section 3 of the binder-gauntlet dossier template from Anthropic's life-sciences repository reports each design against each panel protein, giving the confidence and whether a pose forms at all. Low is the goal for paralog and off-target rows. Ortholog rows, which cover the corresponding protein in other species, are handled differently: they are reported as predicted cross-reactivity, which may be wanted or not depending on the use case.

A low score is also not proof. The template requires the dossier to state that co-folding confidence separates on-target from off-target only roughly.